**Surely if the Java SDK rejects `default` in my tool schema, sending it to Claude is pointless?**

*I figured the client-side check was a copy of the server's rules.*

The two rule sets differ. The check that the Anthropic Java SDK runs inside `addTool()`, on the beta `MessageCreateParams` builder, is close to the Claude API's supported subset of JSON Schema, but it isn't the same. `default` and `pattern` are two examples of what the SDK check rejects, so a local failure tells you only the SDK's verdict.

To have the API judge that tool's schema instead, add a second argument. For a tool class named `GetWeather`:

```java
.addTool(GetWeather.class, JsonSchemaLocalValidation.NO)
```

This applies to that single tool. Tools added with the one-argument form still get the local check by default.